# Questions about unfinished work in idle SSH and WSL sessions (Claude Desktop on 3P)

These answers apply to Claude Desktop on third-party (3P), version 18.19841.0 or later, when an administrator has set `codeSessionRetentionIncludeSshAndWsl` to `true`. That key lets the app delete idle Code sessions on SSH hosts and in WSL, based on the period in `codeSessionRetentionDays`.

**Does running work protect a session?**
It postpones the deletion. In an SSH session, three things cause a delay: a background command that the app knows of, a scheduled task that the app knows of, and a message that is waiting to be sent.

**What if the host is disconnected, or the session is in WSL?**
The app can't end the Claude Code process in either case, and such a process also delays the deletion.

**How long does the delay last?**
Usually until the session's idle time reaches the period plus 37 days. The app then deletes the session regardless.

**What happens to the process then?**
With a connection to the SSH host, the app ends the process before deleting, and the process's background commands stop with it. A process that the app couldn't end can go on running on the host or in the WSL distribution.

**What is lost?**
Unsent messages that were waiting and unsaved edits are lost.

**Can the conversation continue afterward?**
It can if Claude Code's transcript is still on the host and resuming a saved session is available. The user starts a new session from that transcript, and the app copies the conversation back to the device. Once the host or WSL distribution no longer has the transcript, the conversation is gone.